**Post-incident review (illustrative): the Claude Code session whose last reply never synced**

*System.* An hourly job in a Claude Enterprise organization copies local sessions, meaning sessions that run on users' machines, from the Compliance API endpoint `GET /v1/compliance/apps/sessions/local`.

*What happened.* The 10:00 run started while a session's final Claude API call, made at 09:59:50, was still indexing. New calls become queryable only after a short processing delay. The 11:00 run used `updated_at.gte=2026-07-09T10:00:00Z`, the previous start time exactly, so the call fell before the bound. No error appeared, and no later run returned the session.

*Why nothing flagged it.* Local sessions have no `status` field to check for completion. Each one is a series of captured inference calls with no server-side lifecycle status. Its visibility depends on retention, which applies to each call individually.

*Fixes.*

1. The bound now sits a few minutes before the previous run's start:

```bash
curl --fail-with-body -sS -G \
  "https://api.anthropic.com/v1/compliance/apps/sessions/local" \
  -H "x-api-key: $ANTHROPIC_COMPLIANCE_ACCESS_KEY" \
  -H "anthropic-version: 2026-10-21" \
  --data-urlencode "updated_at.gte=2026-07-09T09:55:00Z"
```

2. Overlap produces repeats, so the job deduplicates sessions on `id`, re-fetches their transcripts, and deduplicates messages on `id`.
3. `created_at` was rejected as a key. It is the UTC time of the earliest retained call and moves forward as old calls expire, while `updated_at` marks the last call. A session disappears once all its calls have aged out.
4. A periodic reconciliation pass now covers an older window, which is more thorough than a wider overlap. The list's `updated_at` is a lower bound that can briefly lag for a session still active at a page boundary or the upper end of a `created_at` window. Retrieving a session or its messages always reflects the exact latest retained call.